**A conversation on a new operator's first day with self-hosted Claude Managed Agents**

"How did we get access?" Tomás asked.

"Through our Anthropic account team," said Wen. "Our Claude Console organization has it now, so you sign in to the Console and switch to that organization."

"And if an upgrade goes badly, I roll back?"

"Only when it causes a problem you can't fix. Rolling back puts us on the release we ran before. If the upgrade itself failed, troubleshoot it first, because you may be able to finish it."

"I assumed I'd start the old release with its old configuration files, untouched."

"You do use the old files, but they can give back access we took away later. Replace `auth.issuers`, the sign-in issuers setting, with its current value, or one person might be able to pass as another. Take out anything the new files don't allow, like a group's role or an allowed host. Update every credential replaced during or after the upgrade. If we turned on the egress gateway after upgrading, turn it on in the old files too, or sandboxes get their earlier network access back."

"Does our own authorization service catch the rest?"

"Not on 0.18.0 or earlier. Those releases ask it about a whole resource, such as a memory store, and never about the parts. Suppose a rule denies only part of a memory store: deny the entire store before the rollback."